A new change or task that comes to mind while Claude is busy can be sent right away. There are two ways to do so: line up several messages together, or continue the conversation while the earlier turn is still in progress. No completed result is needed first. Anthropic product designer Nate Parrott pointed this out in July 2026 about Claude Design, the company's tool for creating visual work with Claude.